**Q: I suspect that deploying Claude Code's HIPAA example files does nothing for the GitHub Action we run. Is that the case?**

It is. The example files in the anthropics/claude-code repository, `settings-hipaa.json` and `managed-mcp-hipaa.json`, are deployed on a computer, and they don't cover sessions that never read the computer's settings. The README names three such cases: the Claude Code GitHub Action, personal accounts on unmanaged computers, and browsers or other apps. It leaves all of them to the organization's identity provider and network controls, so those systems are where any limits on such sessions need to be set.